**Q: Which side dials whom in a Claude Enterprise MCP tunnel? I always assumed Anthropic opens a connection into our network.**

It works the other way around. `tunnel-client`, running inside your network, connects out to Anthropic and stays connected, so the stack needs outbound connections. Requests for your private Model Context Protocol (MCP) server then follow this sequence once a member uses the connector in claude.ai:

1. Claude sends an encrypted request to the tunnel client.
2. The tunnel client passes it, still encrypted, to the proxy, `mcp-proxy`.
3. The proxy decrypts it, finds the matching route and forwards it to the MCP server.
4. The response retraces the path, encrypted from the proxy through the tunnel client back to Claude.